**Code Review (Claude Ship agent)**

Code Review is a Claude Ship agent that can review each GitHub pull request automatically. It is a different agent from Claude Approvals, the Claude Ship check that reports who still has to approve a pull request under a policy file. The two agents interact: an Approvals policy refers to Code Review through the `claude/code_review` classifier, and adding a policy file can stop automatic reviews unless a rule for the changed files names that classifier. Claude Approvals is in public beta for Claude organizations on Team and Enterprise plans.